**Q: Can I attach the refusal fallback middleware to my Managed Agents setup? I figured it covers anything Claude-related that goes through the SDK.**

It doesn't reach that far. Client-side fallback, the beta SDK middleware that retries a refused request on the next model in your list, works only on the Messages API. The calls it handles are the SDK's beta Messages methods, such as `client.beta.messages.create` in Python. Managed Agents isn't covered, so when a turn is refused there, you need to handle that refused turn separately. If your product uses both, the middleware can serve the Messages API traffic, and the Managed Agents side needs its own refusal handling.